`streamStreaming(session.id())` comes before `send(...)` when a Java program drives a Claude Managed Agents session through the Anthropic Java SDK's `beta()` namespace. The first call opens the session's event stream, and the second delivers the user message from inside the try block. A stream carries only the events that occur once it is open, so this sequence lets it catch the events that the message triggers.

```java
try (var stream = client.beta().sessions().events().streamStreaming(session.id())) {
    client.beta().sessions().events().send(session.id(), EventSendParams.builder()
        .addEvent(BetaManagedAgentsUserMessageEventParams.builder()
            .addTextContent("Summarize the repo README")
            .build())
        .build());
}
```